**Q: The authorization server behind my MCP server has Dynamic Client Registration switched on. Harmless to leave it?**

Not if the endpoint is open. Dynamic Client Registration (DCR) lets clients register themselves at the authorization server, and with an open `registration_endpoint`, anyone can register a client.

What to do depends on the Model Context Protocol (MCP) clients that connect to your server. If they don't depend on DCR, disable it. A client can also identify itself with a pre-registered ID or with a client metadata document. If some clients do depend on DCR, keep it on and restrict registration with controls such as trusted hosts and rate limits.